**Can I use `ant apply --dry-run` as a PR check that fails when the plan can't be applied?**

Not through its exit code. `ant apply --dry-run .` is the right `ant` CLI command for pull requests, but it is informational only: it exits 0 even when the plan is blocked. A green check therefore doesn't tell you that the later apply will go through.

What it does give you is a printed plan of the changes to your Claude API resources, such as agents, environments and deployments, for reviewers to read. It applies nothing and leaves the lockfile, `claude-lock.json`, unwritten.

```bash
ant apply --dry-run .
```

Reviewers need to read the output itself to notice a blocked plan.